Three doubts keep Priyanka, a computational biologist, from leaning on AI. She does not want to paste her dataset into a chat, she cannot tell how an answer was reached, and she is unsure whether a multi-step job done without her would be right. The Claude Academy course AI Fluency for Scientists (beta) lists learning outcomes that match all three. By the end, a learner can get help analyzing sensitive data without sharing the data itself. A learner can also request checkable answers, meaning the code, the assumptions and the sources are shown. The third skill is handing off an entire workflow and then testing whether the result deserves trust.